A product manager sends Elif a claude.ai link to an artifact, a page holding the mock-up for a new checkout screen. Elif has been copying the content of such pages into local files by hand before asking Claude Code to build from them.

Giving Claude the link is the more direct route. Claude Code 2.1.277 (September 18, 2026) improved artifact link handling so that Claude reads claude.ai artifact links with the Artifact tool instead of fetching them with WebFetch. The condition is that the Artifact tool is available in the session; the change applied only then.

Elif pastes the link into her prompt and describes what to build. If the Artifact tool asks for permission, the prompt is easier to read too: the same release shortened its sentences and named pages and artifacts by title or file name.